**My understanding is that with the JFrog plugin for Claude Code, an agent gets its artifacts through Artifactory and our own policies apply to them. Have I got that right?**

Yes. JFrog's official plugin for Claude Code lets agents consume artifacts through Artifactory, and its listing says the plugin makes this easy. In Artifactory those artifacts are scanned, verified and governed by your organization's security and compliance policies. So the rules that govern what the agent consumes there are the ones your organization has set. Among the capabilities that JFrog lists for artifacts are vulnerability scanning, provenance verification and curation checks.